Text deliverables stuck in `/mnt/session/outputs/` of a Claude Managed Agents (beta) session can still be retrieved when the session-scoped file list (the `scope_id` filter) errors out or an older SDK lacks it. The agent can be told to `read` each file and reply with what it contains, which arrives as streamed `agent.message` text. Non-text files cannot be recovered this way, and the reply is paid for in output tokens, which makes it a stopgap only. The request is sent as a follow-up `user.message`.